Naming a personal Claude Code mod after one of the organization's mods does not get it past a policy that limits mods to managed ones. The check looks at the tier the CLI pinned on the module, which for a person's copy is still `user`, and nothing the module claims counts. An organization should also know that its own plugin lands in the `user` tier when no list seats it, losing its hooks module while its command hooks remain. This is how `sec-default` applies its `allowManagedModsOnly` option.